**Six Claude Code settings disabled by Claude for Government**

`apiKeyHelper`, `proxyAuthHelper`, `awsAuthRefresh`, `awsCredentialExport`, `gcpAuthRefresh`, and `otelHeadersHelper` are Claude Code settings that stop taking effect once a user signs in to Claude for Government, where Claude Code is in early access. The organization's settings, delivered by the gateway sign-in, turn all six off. Where a value was set makes no difference: each setting is disabled wherever it appears. An agency whose proxy needs `proxyAuthHelper` should talk to its Anthropic representative before deploying.